**Q: Every single call to Claude Fable 5.2 returns 400, even a one-line hello. I've rewritten the JSON three times. What am I missing?**

Check your organization's data retention setting, because the payload may be fine. When an organization is set to zero data retention (ZDR) or to a retention period below 30 days, the Claude API returns a 400 on every request to Claude Fable 5/5.1/5.2, Claude Mythos 5/5.1/5.2 and, unless the organization is authorized, Claude Opus 5.6. If that setting is the cause, editing the request body won't help. Switch to a model that has no such requirement, for example `claude-opus-5-5`, unless you choose to turn retention on.